At a video rendering service, one shared IAM role serves the web backend, the analysts' scripts and the fleet of machines that pull agent jobs from Claude Platform on AWS. A developer is about to add job-pulling permission to that shared role because it is the quickest fix.

The action in question is `aws-external-anthropic:ProcessEnvironmentWork`, and it should go only to principals that run self-hosted environment workers. Whoever holds it can poll for, acknowledge, heartbeat, stop and post results on environment work items, which the backend and the analysts have no reason to do.

The better arrangement gives the worker fleet its own role. The `AnthropicSelfHostedEnvironmentAccess` managed policy already includes `ProcessEnvironmentWork`, so the developer attaches that policy to the fleet's role and leaves it off the shared one.